**List of allowed hosts in own-model-provider deployments**

The list of allowed hosts, which your admin controls, decides which pages Claude can fetch in Cowork when your organization deploys Claude Desktop with its own model provider. The usual rules about which links Claude fetches without asking and which need a prompt don't apply in such a deployment. An admin can instead set up a connector that fetches pages for Claude. That connector, not the list of allowed hosts, then decides which pages Claude can fetch.